A developer is building a Claude agent for a gym chain's membership desk. It looks up members, updates billing details and writes notes, but it never charges anyone. She has drafted a few house rules about card numbers and wonders whether payment guidance is relevant to her at all.

Anthropic publishes a ready-made system prompt block titled "Payments, account numbers, and financial records." It recommends adding that block to any agent that deals with payments, account numbers, or figures others depend on, and copying it word for word. The text addresses full account numbers, claims about completed checks, report figures, payments, and messages written in a person's name.

Her agent benefits even though it pays no one, since the opening three sentences suit any agent working with customer records. She should paste the block into the system prompt and test it on real membership tasks.